Tomás is a brand designer choosing colors for a museum's ticket page. He likes a soft teal for body text and icons but needs to know how strongly it must stand out from the background. The accessibility-review skill in the Design plugin, from Anthropic's knowledge-work-plugins repository, gives the numbers under the Perceivable heading of its WCAG 2.1 AA quick reference.

Criterion 1.4.3 asks for a contrast ratio of at least 4.5:1 for normal text and at least 3:1 for large text. Criterion 1.4.11 covers non-text contrast and asks for at least 3:1 for UI components and graphics. Tomás's body text therefore has to reach 4.5:1, while his icons need 3:1. Two more Perceivable criteria concern the rest of his page: 1.1.1 says non-text content has alt text, and 1.3.1 says info and structure are conveyed semantically.